**Design note: how Claude Design isolates and protects project previews**

Claude Design generates work that runs. Someone can describe a user interface and receive a working interactive prototype or mockup, or ask for a single-page microsite or landing page. Collaborators refine the result by leaving inline comments on the canvas and asking Claude to make the changes, and later export the design intent for Claude Code or the team's existing development workflow. Because previews contain code, Claude Design treats them as something to contain, using two mechanisms.

**Isolation.** Each project preview loads in a sandboxed iframe, an embedded frame with restricted reach, and that frame is served from a separate content domain operated by Anthropic. The arrangement helps keep each preview in its own space, apart from other previews. Whatever code a preview holds has no route to the user's Claude account, their login, or the editor.

**Access control.** Opening a preview requires a signed token, a short-lived pass that proves the viewer is allowed in. Claude compares the token against the project's sharing permissions on every open. The practical consequence is immediate revocation: once a person's access is removed, they are locked out right away.

The two mechanisms answer different questions. The sandbox limits what a preview's code can touch, and the tokens determine who can view the preview at all.